**Why recent on-chain activity can look like a TRES discrepancy**

A wallet with recent on-chain activity may show a gap between its TRES Finance amount and its DeBank amount. The reason is timing: TRES Finance balances are only as current as the last sync. This effect is called sync lag, and it is a caveat that the tres-asset-balance-validation skill, part of the TRES Finance plugin for Claude Code, attaches to the discrepancy reports it produces.